Someone who wants Claude connected to IronFlock's cloud service, and who expects to authenticate by signing in through a browser, will find that connection in the Claude marketplace under the plugin name IronFlock. The cloud is the target of this plugin; reaching a local installation directly is handled by a separate, optional plugin called IronFlock Appliance.